**Worked example: splitting a message batch pipeline across IAM roles on Claude Models on Google Cloud (Anthropic managed)**

A team runs a nightly job on Claude Models on Google Cloud (Anthropic managed). One service submits message batches, and another collects the results in the morning. The team maps each call to its Google Cloud IAM permission to find the smallest predefined role for each service.

The submitter makes these calls:

| Call | Permission | Roles |
| --- | --- | --- |
| `POST /v1/messages/batches` | `messageBatches.create` | Admin, User |
| `POST /v1/messages/batches/{message_batch_id}/cancel` | `messageBatches.cancel` | Admin, User |
| `DELETE /v1/messages/batches/{message_batch_id}` | `messageBatches.delete` | Admin, User |

None of the three is open to Viewer, so the submitter gets `roles/claude.user`. That role holds everything in `roles/claude.viewer` and every other permission on workspace resources, so the submitter also receives permissions such as `messages.create`, `messages.countTokens` and `environments.processWork`.

The collector first finds batches with `GET /v1/messages/batches`, authorized by `messageBatches.list`. It then reads a batch's metadata at `GET /v1/messages/batches/{message_batch_id}` and downloads the output from `GET /v1/messages/batches/{message_batch_id}/results`. Those last two routes share one permission, `messageBatches.get`. Admin, User and Viewer all hold `messageBatches.list` and `messageBatches.get`, so `roles/claude.viewer` is enough for the collector.

If the collector later needs to delete a batch after downloading it, Viewer will no longer suffice, and that step needs User or Admin.

For auditing, the `claude.googleapis.com` service has two log types, Data Access and Admin Activity. All the message batch routes in this pipeline, including cancel and delete, have the Data Access type.